A chess-coaching site turned Claude down to its cheapest setting and expected reasoning to disappear. The logs show that tricky endgame questions still consume thinking tokens, and the developer files it as a bug.

This is how the effort parameter on Claude Platform is meant to behave. Effort, set with `output_config.effort` in the Messages API, is a behavioral signal and not a strict token budget. At a lower level Claude still thinks when a problem is difficult enough, only less than it would at a higher level.

Where adaptive thinking is available, effort is the recommended way to control thinking depth. On Claude Opus 5.6, adaptive thinking is always on, so `low` reduces thinking without removing it. The separate `max_tokens` limit counts thinking on Claude Opus 5.6, which means it has to leave room for the endgames that do trigger reasoning.